A strategic question about planning a future project calls for the modules on ideation, risk, optimization and parameters, numbered Skills 1-4. One about navigating a current project calls for decision trees, adversity and inversion, numbered Skills 5-7. Communication and synthesis map to Skill 8, while comprehensive workflow orchestration maps to Skill 9. Claude is told to pick the most appropriate of these under the strategic question option of scientific-problem-selection, a skill in Anthropic's bio-research plugin (repository anthropics/knowledge-work-plugins).